**Q: I put our organization ID in `forceLoginOrgUUID`, yet a colleague signed in to Claude Desktop with a different Claude Console organization and it worked. Is that a bug?**

It's expected. The `forceLoginOrgUUID` key, which holds organization IDs, doesn't limit **Sign in with Claude Console** on its own. When a user selects a Claude Console organization that the key leaves out, Claude Desktop 4.16336.0 or later writes a warning to `main.log` and goes on using the sign-in.

Refusing such a sign-in takes a second key. On Claude Desktop 5.11492.0 or later, set `enforceConsoleSignInOrgList` to `true` in the same managed profile, after adding the ID of every allowed Console organization to `forceLoginOrgUUID`.